VinSolutions CRM is Cox Automotive's customer relationship management platform for communications between dealers and consumers. With Claude generating personalized emails and texts in it, Cox Automotive more than doubled two measures, according to Anthropic's case study: consumer lead responses and test drive appointments. The case study's headline summarizes the result as a "2x increase" in consumer lead responses and test drives.